The social-content-engine skill, part of Anthropic's small-business plugin, treats the content calendar as its durable artifact. According to its gotchas file, the calendar is the reason the skill is "a content operation and not a campaign generator." The file warns about what happens when each run begins from a blank calendar: the business owner has to re-approve dates that were already approved, and posts scheduled earlier quietly get duplicated or dropped.